Of the usual proxy variables, `HTTPS_PROXY` is the one that a Claude Enterprise MCP tunnel uses on a network with a forward proxy. The setup component and the tunnel client both receive it, and its value begins with `http://`, as in `http://proxy.example.corp:3128`. Leave `HTTP_PROXY` unset. `NO_PROXY` is unnecessary because the forward proxy carries only connections to Anthropic.